**`error.details.error_code` after a failed External Storage delete**

`error.details.error_code` gives the reason an Admin API delete of an External Storage failed. That resource is Anthropic's record of a customer-owned bucket in Enterprise Frontier Safeguards (beta).

- `external_storage_in_use`: a workspace has used the bucket. The status stays `active` or `draining`, even after the last detach. Contact your Anthropic account team.
- `external_storage_in_workspace_policy`: your organization's policy lists the bucket. Take the bucket out of the policy in the Claude Console, then send the delete again.